`/commercial-legal:review`, a skill in Anthropic's Commercial Counsel plugin, handles two document types as notes for another review skill. A Data Processing Addendum or Data Processing Agreement (DPA), either as an exhibit or standalone, is noted for the data protection section of vendor-agreement-review. A Service Level Agreement (SLA) attached as an exhibit is noted for the SLA section of saas-msa-review.